A startup founder building a product with Claude suspected that a usage study might single out her company and chart what her team was working on month by month. Anthropic's Clio system does not operate that way when it is used for research or aggregate product-usage analysis. In those uses, every insight Clio produces concerns broad, aggregate patterns only, and Clio never analyzes the behavior of any specific individual or customer. The questions it answers are about trends across many users, not about one account. The founder should keep one distinction in mind: Anthropic separately runs a different version of Clio to improve its safety systems, and results from that version can be linked back to individual accounts, with viewing limited by strict access controls to a small number of authorized staff.